**Letting participants choose their own Zoom breakout room**

To let participants pick a breakout room themselves in an app built on the Zoom Windows Meeting SDK, set `IsParticipantCanChooseBO` to `true`. The Zoom plugin example (anthropics/knowledge-work-plugins) groups it under participant permissions with `IsParticipantCanReturnToMainSessionAtAnyTime` and `IsAutoMoveAllAssignedParticipantsEnabled`. Webinars get their own group of settings, namely `IsPanelistCanChooseBO`, `IsAttendeeCanChooseBO` and `IsAttendeeContained`. Every one of these belongs to the breakout room settings struct, `BOOption`.

```cpp
BOOption option;
option.IsParticipantCanChooseBO = true;
option.IsPanelistCanChooseBO = true;   // webinar
option.IsAttendeeCanChooseBO = true;   // webinar
```